An old database backup was restored at a flat-pack furniture company, and the column linking each assembly manual to its stored copy on Claude Platform came back empty. The developer still knows the names, such as `bookshelf-manual.pdf`, but has lost the identifiers.

They can be recovered from the Claude Files API itself. Iterating `client.files.list()` in the TypeScript SDK exposes `f.id` next to `f.filename` for each stored file:

```typescript
import Anthropic from "@anthropic-ai/sdk";

const client = new Anthropic();

for await (const f of client.files.list()) {
  if (f.filename === "bookshelf-manual.pdf") console.log(f.id);
}
```

The printed value looks like `file_011CNha8iCJcU1wXNR6q4V8w`. That ID string is the argument that `client.files.retrieveMetadata`, `client.files.download` and `client.files.delete` take, so it belongs back in the empty column. The Files API is out of beta and needs SDK 0.119.0 or later with no beta header; it is unavailable on Amazon Bedrock and Google Vertex AI.